The Featurebase plugin in the Claude marketplace includes a single component, a connector that is also named Featurebase. That connector connects to mcp.featurebase.app. It is the only item shown under "What's included" on the plugin's listing, for a plugin that links Claude to Featurebase for customer support, feedback, CRM, tickets and help center workflows.